# Worked example: auditing a model inventory for computer use support

An engineer inherits five services and must find out which could use Claude's computer use tool, the feature that lets Claude operate a desktop through screenshots, mouse and keyboard. The audit asks two things of each service: whether its model supports computer use, and whether its code names an older tool version.

| Service | Model | Tool type in code | Model supports computer use |
|---|---|---|---|
| Reports | `claude-fable-5-1` | none | Yes |
| QA bot | `claude-opus-4-6` | `computer_20251124` | Yes |
| Intake | `claude-haiku-5-5` | none | Yes |
| Archive | `claude-sonnet-5` | none | Yes |
| Research | `claude-mythos-5-2` | none | Yes |

The last column comes from matching against the supported models. The Mythos entries are `claude-mythos-5-2`, `claude-mythos-5-1` and `claude-mythos-5`, and Fable has `claude-fable-5-2`, `claude-fable-5-1` and `claude-fable-5`. Opus contributes `claude-opus-5-6`, `claude-opus-5-5`, `claude-opus-5`, `claude-opus-4-8`, `claude-opus-4-7`, `claude-opus-4-6` and `claude-opus-4-5-20251101`. The remaining models are `claude-sonnet-5-6`, `claude-sonnet-5-5`, `claude-sonnet-5`, `claude-sonnet-4-6`, `claude-haiku-5-5` and `claude-haiku-4-5-20251001`.

A "Yes" does not settle the tool version, because not every model takes every version. To find older integrations, the engineer searches the code for the two tool types that preceded `computer_toolset_20260801`, namely `computer_20251124` and `computer_20250124`, and for the beta headers `computer-use-2025-11-24` and `computer-use-2025-01-24`.

Only the QA bot matches. Integrations on either earlier version can move to the toolset, but Claude Opus 4.6 supports only `computer_20251124`, so this bot would need a different model first.